An estimator pricing a customer job needs the winning finisher's piece prices, tooling cost and lead time in one place, without reopening the vendor's PDF.

In Anthropic's claude-for-manufacturing plugin, the selection record (the buyer's stated decision, written by the `supplier-quote-request` skill) holds these in its `awarded` list. The list is required only when `decision` is `award` or `split_award`. Each entry carries `bid_ref`, `supplier_id`, `supplier_name`, `breaks`, `tooling_price`, `lead_time_production`, `validity_until` and `approval_status`. A break is one quantity tier, given with quantity, uom, unit_price and currency as on the bid. This sample entry uses made-up data from the supplier-bid contract:

```yaml
awarded:
  - bid_ref: SRC-2026-10-14-PN-4471-B-BO/VEND-5120/1
    supplier_id: VEND-5120
    supplier_name: "Example Finishing"
    breaks:
      - { quantity: 50, uom: each, unit_price: 3.10, currency: USD }
      - { quantity: 200, uom: each, unit_price: 2.20, currency: USD }
    tooling_price: 0
    lead_time_production: "5 working days from receipt of parts"
    validity_until: 2026-12-21
    approval_status: approved_single_source
```

The `quote-build` skill prices the outside-processing line from the awarded break.